**Q: I've read that removing all thinking from history is allowed, so I strip it everywhere, including the last assistant message that just asked for a tool. Fine?**

Make an exception for that message. The Claude API's preserved thinking rules do let you leave out `thinking` blocks from the start of the history, from the end, or entirely. However, an assistant turn containing a `tool_use` block (the model's request to run a tool) that hasn't yet received its `tool_result` (your reply with the output) should keep its thinking. Before stripping a turn, have your code check whether any of its tool calls is still unanswered, and if so send that turn's thinking back along with it.